`buyer_reason` is an optional field, typed string or null, on the selection record in Anthropic's claude-for-manufacturing plugin. The selection record is written when a buyer says which supplier bid they chose, and this field holds the buyer's own words, verbatim. The supplier-bid contract adds that the reason is "Never written for them". Its worked example, built on sample data, shows:

```yaml
buyer_reason: "Approved source, no tooling, fits the Example Hydraulics date."
```